An internal plugin marketplace is a Claude Code marketplace that an organization stands up for itself, as an option beside the official Anthropic one. Plugins bundle LSPs, MCPs, skills, agents, and custom hooks. Once the internal marketplace exists, check the marketplace reference into `settings.json`, and it is added automatically for every developer.